**Our test teardown detaches a Claude Tag Bundle and sometimes gets `404`. Setup never complains when it runs twice. Why the asymmetry?**

The two requests treat repeats differently in the Claude Tag API (beta, Claude Enterprise organizations only). Attaching a Bundle to a Slack channel or workspace that already has it returns `200` with the existing Bundle target, the record of that attachment. Detaching a second time returns `404`. If your teardown can run twice, expect that `404` on the second pass and handle it.

Your fixtures can also rely on a stable ID. When the next run attaches the same Bundle to the same channel or workspace, the target ID is the one you had before the detach.